`predefined_agents` under `workflows` tells a Claude Managed Agents (beta) workflow run which previously created agents it may use. A workflow run is the background execution of a program the agent writes to run many agents in phases. The member sits in the `multiagent_20261001` block, with `[...]` standing for the entries:

```text
workflows: {"type": "enabled", "predefined_agents": [...]}
```

At most 20 entries fit, written in the same forms as entries of the roster, `subagents.predefined_agents`. Amazon Bedrock does not take this block type.